**Writing setup notes for two teams, one Python and one PHP. Is the version cap the same number for both?** *Both call a Claude model numbered 4.6 or lower on Amazon Bedrock.*

The caps have different numbers but the same purpose. Python stays below version 2:

```bash
pip install -U "anthropic[bedrock]<2"
```

PHP stays below 1.0, and its command also installs the AWS SDK for PHP:

```bash
composer require "anthropic-ai/sdk:<1.0" aws/aws-sdk-php
```

Each command installs the last major Anthropic SDK version from before API version `2026-10-21`. The latest SDK sends that version by default, models numbered 4.6 or lower don't support it on Bedrock, and such requests can fail with a 400. Tell both teams to leave the caps in place.